**Since I required a customer-managed key in our policy, colleagues can't create EFS workspaces. What did I miss?**

*Our key isn't registered with Anthropic yet. I figured that could wait.*

It can't wait. With Enterprise Frontier Safeguards (EFS), in beta on Claude Platform, a key has to be registered, or a bucket added, before the policy for new workspaces requires it. Otherwise no one can create a workspace that keeps Sealed Safety Data, which is the prompts, responses, and model reasoning encrypted in Anthropic's format. Create the key in your own key management service, open the Data retention page in the Claude Console, select **Organization**, and register the key under **Encryption keys**. The same ordering applies to customer-owned storage, and workspaces can use a bucket once **Test setup** passes.